"Anthropic apps - Claude Code and computer use" is a four-lesson module of the Claude Academy course "Building with the Claude API". The lessons are titled Anthropic apps, Claude Code setup, Claude Code in action and Enhancements with MCP servers, where MCP means Model Context Protocol. The module comes after Model Context Protocol and before Agents and workflows in the course outline.